**How should my MCP server give the model background information?**

*I've got data that would help the model understand what it's working on. It isn't an action and it isn't an instruction, it's just material. Where does that go?*

That material matches Resources. The Model Context Protocol (MCP) specification, version 2026-07-28, defines Resources as structured data or content that provides additional context to the language model. They are one of three primitives, the fundamental building blocks that MCP servers provide. File contents and git history are typical examples. You were right to separate them from actions and instructions: actions are covered by Tools, which are executable functions, and instructions by Prompts, which are pre-defined templates. Resources are application-controlled, attached and managed by the client.